A controller at a company that holds crypto assets has started using Claude Code. She wants help with her blockchain books, above all with the floods of tiny entries that reach the ledger, and she asks what she needs to set up.

The TRES Finance plugin is the official TRES Finance plugin for Claude Code. It covers blockchain accounting workflows, ledger management and transaction analysis, and it is organized as a set of skills. The skill for her problem is `tres-rollup-rules`, which proposes rules that consolidate repetitive sub-transactions into summary entries.

The skill has one stated prerequisite, written in its compatibility field: "Requires TRES Finance MCP connector". All of its GraphQL queries run through that connector, so she needs the connector in place alongside the plugin before the skill can read her wallets or rules.